Handling each file as though the public could already read it is the first working rule for Claude in one of Anthropic's GitHub repositories. The reason given is that the repository is "destined to be public", so a file is to be treated as published from the start. This rule stands at the top of `CLAUDE.md` in anthropics/claude-code-playground, the collection of Claude Code setups, skills and demos maintained by the Anthropic DevRel team.